`get_mechanism` is a tool in Claude's ChEMBL connector that accesses manually curated mechanism of action data for approved drugs. A mechanism of action describes how a compound interacts with its biological target, for example "Cyclooxygenase inhibitor". The data also carries action types such as INHIBITOR, AGONIST, and ANTAGONIST, and it comes with supporting references. The information is held in EMBL-EBI's ChEMBL database.